**Fastest smoke test for a new self-hosted Managed Agents environment? I have the `env_...` ID and the key from the Console.**

With the `ant` CLI installed, two shell lines start a worker, the process that polls Anthropic's work queue and executes tool calls on your machine:

```sh
export ANTHROPIC_ENVIRONMENT_KEY=sk-ant-oat01-...
ant beta:worker poll --environment-id env_... --workdir /workspace
```

Tools operate in `/workspace`, and tool calls are sandboxed to it. Two limits affect what you can test this way. The toolset is fixed at `bash`, `read`, `write`, `edit`, `glob` and `grep`, so custom tools need the SDK worker. Memory stores are not mounted: a Claude Managed Agents session with a store attached still runs, but its `/mnt/memory/<store-name>/` directory has nothing in it and no changes sync back.